**fallbacks: .serverDefault**

`.serverDefault` is a value for the `fallbacks:` parameter of `ClaudeLanguageModel` in the beta Swift package `ClaudeForFoundationModels`. A fallback is a model on which the API retries a request that the requested model declined. With `.serverDefault`, the requested model's default fallback configuration applies in place of a list that you name:

```swift
ClaudeLanguageModel(name: .opus5_5, auth: auth, fallbacks: .serverDefault)
```

The API picks the fallback recommended for the policy area of the refusal. For an area with no recommended fallback, the refusal stands. The `auth` value is your credential.